An error in reply to a Claude API request for faster output can mean that the chosen model lacks fast mode, since unsupported models reject `speed: "fast"`. One special case exists: Claude Opus 4.6 with the `fast-mode-2026-02-01` beta header succeeds at standard speed, though not on Claude Models on Google Cloud (Anthropic managed). Success at the higher speed looks different. When a supported model, for example Claude Fable 5.2, serves the request in fast mode, the response's `usage.speed` field contains `"fast"`.